**The `thinking` block in a request (Claude Messages API)**

A block with `type: "thinking"` sent back to the Claude Messages API has two other fields. `thinking` is the text as the API returned it, and `signature` is the exact value from the previous response, used to verify that Claude generated the block. Pass thinking blocks back unmodified and in their original order. A modified block results in a 400 `invalid_request_error`.

```json
{
  "type": "thinking",
  "thinking": "<thinking text as returned>",
  "signature": "<signature as returned>"
}
```